The `triage-nda` skill in the Legal plugin of Anthropic's knowledge-work-plugins repository takes the standard position that employee non-solicitation provisions do not belong in non-disclosure agreements. It considers them appropriate in employment agreements, M&A agreements or specific commercial agreements. Its redline approach is to delete the provision entirely. If the counterparty insists on keeping one, the skill limits it to targeted solicitation, not general recruitment, and sets a short term of 12 months.